**Q: Every example I've seen draws in a pane. Is that the only place a Claude Code mod can put anything on screen?**

No. A pane is a sidebar beside the transcript in a wide fullscreen terminal, or a framed region above the prompt otherwise, and it is just one option. A mod can also draw in a band, and it can change rows that Claude Code already draws, such as the spinner.

A mod can also call Claude Code to show something on its behalf. A toast, a status line, or a log line appears without starting a turn. A question dialog holds a tool call until the user decides, which fits a mod that wants the user's answer before a tool call goes ahead.